What a Python commerce project owns and what it imports are kept separate. Prompt, tools, gates and executor are imported from the `anthropics/commerce-agents` packages. Living in the project are a shell, `evals/`, `tests/`, a copied `skills/` directory for the role, a config (`ShoppingAgentConfig` or `MerchantAgentConfig`) and a subclass of `StorefrontBackend` or `MerchantBackend`. These meet when the project creates a `ShoppingAgent` or `MerchantAgent`, passing `backend=`, `config=`, `client=`, either `skills_dir=` or `skills=`, and a `memory_store=` taken from `commerce-common/commerce_common/memory.py`. The commerce-builder plugin's `/scaffold-commerce-agent` command prescribes this split.